Anthropic's Verification Portal (`portal.anthropic.com`) is where a platform's end customer links a Claude Platform user profile to their own Anthropic organization. A user profile is the record that lets Anthropic tell one end customer's traffic apart from the platform's other traffic. Once the link is made, the portal does not redirect the end customer to the platform's product, and Anthropic sends the platform no notice about it. The platform's own interface should therefore tell the end customer to come back when they have finished.